**Planning memo: adding a Claude Platform on AWS workspace**

Our team runs Enterprise Frontier Safeguards (EFS, in beta) on Claude Platform with an Amazon S3 bucket for Sealed Safety Data, the encrypted record of prompts, responses, and model reasoning. We are adding an EFS workspace on Claude Platform on AWS. These are the habits that carry over and the ones that don't.

**Changes: the second storage setting.** Today **Safety Case and Transcript storage** shows **Not copied to your storage**, meaning Anthropic doesn't copy Transcripts (readable prompts and responses) or Safety Cases to our storage. We still get Safety Cases, but only because our organization has access to the Safety Cases API. Leaving the setting without a bucket is an option on Claude Platform alone. EFS requires the bucket on Claude Platform on AWS, as it does on Claude Models on Google Cloud (Anthropic managed).

**Changes: the time to fix a broken S3 bucket.** On Claude Platform, Anthropic deletes Sealed Safety Data that hasn't reached the bucket about 72 hours after the request. On every other platform, including the one we're adding, deletion can happen as early as about a day after the request.

**Stays the same: our own bucket for Sealed Safety Data.** All three platforms require it.

**Stays the same: the effect on requests.** If Anthropic can't write Sealed Safety Data, requests continue through a grace period of up to 24 hours and might be refused afterward. If only the Transcript and Safety Case storage fails, neither of our two platforms blocks requests, but no Transcripts or Safety Cases arrive there until writes work again.